**How does Anthropic's autonomy prompt get Claude Fable 5.1 to notice it's about to quit on a to-do list?**

The autonomy system prompt block includes a self-check to run before the turn ends:

```text
Before ending your turn, check your last paragraph. If it is a plan, an analysis, a question, a list of next steps, or a promise about work you have not done ('I'll…', 'let me know when…'), do that work now with tool calls. That includes retrying after errors and gathering missing information yourself. Do not stop because the context or session is long. End your turn only when the task is complete or you are blocked on input only the user can provide.
```

This leaves Claude Fable 5.1 two valid reasons to stop: the task is finished, or only the user can supply what's needed. An error calls for a retry, and a lengthy session is explicitly ruled out as a reason.